**Finding out where the agent's commands actually run**

A hobbyist runs an agent that tidies a home photo library on a small server. Wanting to watch its activity, she searches for a separate container for each job and finds none. Every output file lands in the same folder.

That is how the in-process pattern works for self-hosted Claude Managed Agents (beta). The worker, the process that claims a session from the queue, also executes that session's tool calls. All sessions use one shared working directory, such as `/workspace`. The self-hosted sandboxes quickstart sets things up this way, with one `ant` CLI worker running every session in a single process.

To see what the agent is doing, she should look at the worker process and its working directory. If she later needs a fresh filesystem, resource limits or per-session network controls, the alternative is the sandbox-per-session pattern.